# Decision guide: which compaction for a tool runner?

Compaction shortens a long conversation. The tool runner (beta) in the Claude API SDKs supports two kinds, which differ in what triggers them.

## Choose a token threshold when size should trigger it

The API summarizes the conversation once it reaches a token threshold, which you can set. The runner then includes that summary in its later requests with no work from you, and the task can go on past the context window.

Setup has two parts. First, put an entry of type `compact_20260112` in the `edits` array of the runner's `context_management` request parameter:

```json
{
  "context_management": {
    "edits": [{ "type": "compact_20260112" }]
  }
}
```

Second, create the runner with the `compact-2026-01-12` beta. The runner won't add that beta on its own.

## Choose on demand when your code should pick the moment

Call a helper on the runner, and compaction happens before the next turn. This call also needs a beta header.

| SDK | Helper |
|---|---|
| Python | `compact_before_next_turn()` |
| Ruby | `compact_before_next_turn` |
| TypeScript, Java, PHP | `compactBeforeNextTurn()` |
| C#, Go | `CompactBeforeNextTurn()` |

## Can one runner use both?

No. While `context_management` contains a `compact_20260112` entry, the runner can't compact on demand. An application that wants to compact after finishing each stage of a job should leave that entry out and call the helper. An application that only needs a long task to keep running can set the entry and the beta, and skip the helper.